**Two spellings of one server, and one that is a different server**

To Claude Managed Agents, `https://mcp.linear.app/mcp` and `HTTPS://MCP.Linear.app/mcp/` identify the same MCP (Model Context Protocol) server, since letter case in the scheme and host is flattened and the final slash is dropped. An explicitly written default port is dropped as well. By contrast, `https://mcp.linear.app:8443/mcp` counts as different because its port is non-default, and so would a URL with another path or subdomain. These normalization rules govern how a vault credential's `mcp_server_url` is matched to a server URL.